# Troubleshooting: Claude Code telemetry never reaches my collector

**Symptom.** OpenTelemetry export is configured for Claude Code, and the backend shows nothing.

**Look for the right signal first.** A setup that exports metrics should show `claude_code.session.count` once a session has started. For a logs-only setup, the test is to submit a prompt and check for the `claude_code.user_prompt` event.

**Read the debug log.** Launch with `claude --debug-file <path>` and open the file at that path. Errors tagged `[3P telemetry]` (3P stands for third-party) are failures of the exporters you configured. Lines that begin with `[Anthropic telemetry]` concern Anthropic's separate operational telemetry and don't point to a fault in your setup.

**Cause: the Enterprise Admin Console chose the collector.** When **OTLP endpoint** is set under **Telemetry & updates**, terminal sessions that export there disregard your endpoint, protocol, and gRPC certificate variables. Setting `OTEL_EXPORTER_OTLP_ENDPOINT` doesn't redirect them, even from managed settings. The fix is to edit that console field. On Claude Code v2.1.331 or later, run `/status`: only terminal sessions that take their collector from the console have a **Telemetry** row, which names the collector's host. A row beginning `not sent to` means the session isn't exporting.

**Cause: the variables live in the repository.** Claude Code ignores OpenTelemetry exporter variables in a repository's `.claude/settings.json` and `.claude/settings.local.json`. Move them to managed settings, to your shell, or to `~/.claude/settings.json`.

**Cause: the collector was entered in the Cowork form.** The OpenTelemetry form for Cowork, under **Monitoring** in the admin console's Data and privacy settings, covers Cowork sessions alone. Neither the terminal CLI nor the Code tab in the Claude Desktop app exports to that collector.